**What exactly is "Sealed Safety Data storage"? Could I use it as a prompt log?**

*I'd love to debug from whatever gets written there.*

It won't work as a log. On a workspace with Enterprise Frontier Safeguards (EFS, in beta on Claude Platform), **Sealed Safety Data storage** sets where Anthropic sends Sealed Safety Data. That data consists of prompts, responses, and model reasoning, encrypted in Anthropic's format. Your team can't read it, even though the bucket belongs to you.

The material meant for your team to read is controlled by the workspace's other storage setting, **Safety Case and Transcript storage**, which sets where Anthropic sends Transcripts and Safety Cases.